**When a required administrative process was left unfinished**

Showing that a plaintiff left an administrative process incomplete is one of three baseline elements of this defense. A statute or regulation must also have required exhaustion, and no recognized exception, such as futility or irreparable harm, may apply. The defense is failure to exhaust administrative remedies, and this version comes from the element templates of the claim-chart skill in Anthropic's claude-for-legal repository, which defer to the controlling pattern instruction or statute.